Sheconomy is an organization that Sachi Shenoy cited in June 2026 as a recent example of the work of the Radiant Data Hub, the Pacific Community Ventures (PCV) program that supports other mission-driven investors' data and AI capabilities. Its founder, Janine, wanted to model what today's world would look like if women in 1925 had earned just as much as men and been just as represented in the economy and politics. PCV used Claude to help tie historical economics research together into the data-backed headlines behind Sheconomy's national campaign.